**Q: My Zoom app is misbehaving and I'd love to see a record of its API calls and webhooks. Can I pull that programmatically?**

The Zoom Marketplace API exposes both kinds of log for an app, each through its own GET endpoint:

```
GET /marketplace/apps/{appId}/api_call_logs
GET /marketplace/apps/{appId}/webhook_logs
```

The first gets API call logs and has the operation ID `Getapicalllogs`. The second gets webhook logs and has the ID `getWebhookLogs`. Both appear under the App tag in the Zoom plugin's Marketplace reference, part of Anthropic's knowledge-work-plugins repository, and both use the base URL `https://api.zoom.us/v2`. That reference advises checking the Zoom API Hub operation page for the exact scopes before implementation.